**Briefing: Meeting Tools in Calendly's Claude Marketplace Listing**

*Scope.* This briefing covers the meeting-related parts of the Calendly listing in the Claude marketplace. The listing names tools, which are individual Calendly operations written as a prefix, a hyphen and an action.

*Events and invitees.* Six tools with the `meetings` prefix are named for events and their invitees. Three concern the event: `meetings-list_events`, `meetings-get_event` and `meetings-cancel_event`. Three concern invitees: `meetings-create_invitee`, `meetings-list_event_invitees` and `meetings-get_event_invitee`.

*No-shows.* Another three `meetings` tools are named for an invitee no-show, with one action each for create, get and delete: `meetings-create_invitee_no_show`, `meetings-get_invitee_no_show` and `meetings-delete_invitee_no_show`. With these, the `meetings` group has nine tools. The names `meetings-create_invitee` and `meetings-create_invitee_no_show` are separate entries, even though one begins with the other.

*Neighboring tools.* Three tools each stand alone under their own prefix. Meeting locations appear as `locations-list_user_meeting_locations`, which sits under `locations` rather than `meetings`. Links and sharing appear as `scheduling_links-create_single_use_scheduling_link` and `shares-create_share`.

*After the meeting.* The listing also describes what a user can do with meeting records. It states that Calendly in Claude lets users find meeting recaps and summarize them, go back over key decisions and action items, and access transcripts. By the listing's account, all of this happens without leaving Claude.